**One agent, two tools of my own: a harmless lookup and a delete. Can Claude Managed Agents treat them differently, or is approval all-or-nothing?**

It can treat them differently. Each custom tool, meaning a tool that your application runs, takes its own `permission_policy` next to `input_schema` in its definition. The three values are `always_allow`, `always_ask` and `auto`. A tool that omits the field gets `always_allow`, so below the lookup uses that default while the delete always asks.

```json
{
  "tools": [
    {
      "type": "custom",
      "name": "find_record",
      "description": "Look up a record by ID.",
      "input_schema": {
        "type": "object",
        "properties": { "id": { "type": "string" } },
        "required": ["id"]
      }
    },
    {
      "type": "custom",
      "name": "delete_record",
      "description": "Permanently delete a record by ID.",
      "input_schema": {
        "type": "object",
        "properties": { "id": { "type": "string" } },
        "required": ["id"]
      },
      "permission_policy": { "type": "always_ask" }
    }
  ]
}
```